**Two yes/no answers, please: vaults in Claude Managed Agents, HIPAA eligible? ZDR eligible?**

HIPAA: no. The ineligibility applies to every sub-feature of Claude Managed Agents, and vaults (the beta feature that stores an end user's third-party credentials so sessions can reference them by ID) are one of those sub-features.

Zero data retention (ZDR): also no, with a single exception. Self-hosted Managed Agents under Legacy ZDR is eligible. A deployment that doesn't match that description falls outside ZDR. Note that the self-hosted exception is attached to ZDR only; the HIPAA status is simply "not eligible."